# Configuration review: skill scanning on bootstrap-managed devices

An administrator proposes these settings for Claude Desktop on third-party (3P) on devices managed by a bootstrap server. The goal is skill scanning, which checks users' skills, and from version 20.10192.0 uploaded plugins, for malicious content.

| Location | Key | Proposed value |
| - | - | - |
| MDM profile | `skillScanningEnabled` | `true` |
| Model list | `inferenceModels` | IDs without "opus", "sonnet", or "haiku" |
| Exceptions | `skillScanningAllowedFingerprints` | Every fingerprint users send, unread |

**Comment 1: the key is in the wrong place.** A device managed by a bootstrap server or the Enterprise Admin Console ignores the MDM profile's value for `skillScanningEnabled`. Set it to `true` in the bootstrap response. It applies at the next configuration check, and nobody needs to relaunch.

**Comment 2: note the memory effect.** On Claude Desktop 20.12914.0 or later, this key being `true` also stops Claude from saving any memory note that a model couldn't check.

**Comment 3: mark the scanning model.** How well malicious content is caught depends on the model, and the app's preference runs from Opus to Sonnet to Haiku to another model in the list. Since these IDs contain none of those names, add `anthropicFamilyTier` with one of the three values to the entry that should scan. Expect that model to stand in for its tier in tasks and Code sessions as well.

**Comment 4: read before allowing.** Fingerprint exceptions need Claude Desktop 20.24353.0 or later and a **Copy fingerprint for your admin** button on the blocked item's page. Read the files, then have the user click the button, then add the fingerprint. Items that an earlier version blocked must be uploaded again first.